The function behind a print shop's quoting assistant has a code comment explaining that sizes are in millimeters, and it silently rounds odd quantities up. The developer notices that Claude seems unaware of both rules and wonders whether it reads the function at all.

It does not. For a user-defined tool on the Claude API, an operation that the developer writes and runs in his own application, Claude never receives the implementation. Only two things reach the model: the schema he provided, and the result his application returned in a `tool_result` block.

Comments, internal logic, and rounding steps in the function stay on his side. To make Claude aware of the millimeter unit, he states it in the schema he sends in the `tools` array. To make the rounding visible, he includes the adjusted quantity in the returned result.